Replacing the system prompt or tool list partway through a compacted conversation endangers only the thinking in turns that were left out of the summary. With no such turns, there is no kept thinking to invalidate. A developer who needs new `system` or `tools` values therefore summarizes the entire conversation and introduces the change on the request that follows. The feature used for that full summary is Claude API on-demand compaction, requested through the `compaction` field under the beta `compact-2026-09-04`.